Putting a personal photo in a heart-shaped frame is an example request shown on a Claude marketplace listing. The request allows two routes for supplying the picture: uploading it, or choosing one already in the user's Picsart Drive. It demonstrates how a user's own media can be used with Picsart Media Studio, the plugin for creating videos and images in Claude.